For a month, a product manager has lobbied developers to mock up her idea, and nobody has time. Niklas Gustavsson, Spotify's Chief Architect and VP of Engineering, said in an Office Hours interview with Claude Code creator Boris Cherny that expressing an idea at Spotify used to take "motivating a bunch of engineers to try to build that for you." With Claude and similar tools, plus Spotify's prototyping infrastructure, he said a person can now have a working prototype "within an hour or two" and start sharing it, showing what the idea looks like in real life with real users and real data. According to Gustavsson, this also helped engineers who weren't very familiar with building in Spotify's mobile apps. He said such things "were unimaginable a year ago, and now we're doing them every day."